**A server whose calls never become tasks in the desktop app**

When calls to a Model Context Protocol (MCP) server never turn into MCP tasks (long jobs that the server runs itself) in a local desktop app session, look at where the server is configured. The remedy for one case is to register the server with the Claude Code CLI and work in a terminal session. That case is a server defined in `claude_desktop_config.json`, since servers from that file are given no tasks.